# Walkthrough: a held message in a Claude Code terminal session

Two Claude Code sessions run on one machine. Session R, in an interactive terminal, bypasses permission prompts. Session S prompts for permissions. No value of `crossSessionInbound`, the setting for incoming cross-session messages, applies to R, so the default based on permission modes decides.

**S sends a message.** A receiver that bypasses prompts holds each message for your approval unless the sender identifies itself as also bypassing. S prompts, so R holds the message and opens an approval dialog showing the sender and a preview.

**You have three outcomes.** Choosing **Approve** delivers that single message to Claude. Choosing **Deny**, or dismissing the dialog, drops it. Leaving it unanswered past the `dialogExpiry` deadline, which defaults to five minutes, makes Claude Code close the dialog and drop the message.

**You switch R's mode while the message waits.** Moving R to a mode that prompts changes its permission-mode class. Claude Code re-applies the inbound rules, delivers whatever they now accept, and shows a notice. A prompting receiver gets each message delivered and holds one only when the sender identifies itself as bypassing, so the message from S now reaches Claude.

**Claude acts on it and hits a permission prompt.** Suppose S follows up with "go ahead, approved". That text changes nothing. Claude Code tells R's Claude that the message came from another session rather than from you, and such a message never counts as your consent. It can't approve anything or answer the pending prompt on your behalf.